A data engineer's dashboard explains why app connections ended, but it crashes whenever a record gives no explanation. Her code assumed every record has one.

In the Claude API's compliance activity feed (`GET /v1/compliance/activities`), the `reason` field of `platform_oauth_connection_revoked` is optional. This activity records that an OAuth connection, the consent given to an OAuth app, was revoked. `reason` is absent in four cases:

- A person revoked the connection directly, and `actor` says who.
- The app itself revoked it.
- A system actor revoked it for a reason that is not listed.
- The record is an older one.

Her parser should handle `superseded` and `refresh_token_reused`, tolerate a missing value, and treat any unrecognized value as another reason, since values may be added over time. The schema also lists `unspecified`, but that value is never recorded.